A Claude Code session, which is one coding interaction with Claude, can carry tags made of keys and values. Setting a key's value, changing it or removing it is tracked in the Compliance API's `GET /v1/compliance/activities` feed, where `session_id` points to the session concerned. The activity type for these tag changes is `ccr_session_tags_updated`.

```json
{
  "type": "ccr_session_tags_updated",
  "session_id": "cse_01HX..."
}
```